Waiting a second or two and resending is the fix when the Claude Enterprise Plugins API returns `503` with `x-should-retry: true` on an installation-setting write. That response means the write was not applied: several arrived together for one plugin, and the server works through them one after another. Issuing them sequentially is the recommended pattern. For a single group on an organization-owned plugin, the Python SDK call is `installation_settings.update`:

```python
client = anthropic.Anthropic()

setting = client.organization.plugins.installation_settings.update(
    "rbac_group_01F3xQqQzXyWvUtSrQpOnMlK",
    plugin_id="plugin_01Hq3vX8kZcN2mB7pR4tY9wL",
    installation_preference="available",
)
print(f"installation_preference: {setting.installation_preference}")
```